A language-tutoring app runs Claude Sonnet 4.6 in one specific Google Cloud region, and its developer plans to move to a newer model while keeping traffic geographically close to the current setup. On Claude Models on Google Cloud (Google managed), the endpoint options depend on the model. Starting with Claude Sonnet 4.5, Claude Haiku 4.5 and Claude Opus 4.5, the platform offers global endpoints and multi-region endpoints. A multi-region endpoint routes requests dynamically within a geographic area. Regional endpoints are offered for Claude Sonnet 4.6 and earlier models, which covers the app's present model. For the upgrade, the multi-region endpoint is the option that keeps routing inside a geographic area, and the global endpoint is the alternative. Regional and multi-region endpoints both cost 10 percent more than global endpoints.